OpenTelemetry logging supplies host and device metadata for Cowork and Claude Code, such as terminal type and workspace paths, that the Claude Enterprise Compliance API's local and remote session endpoints do not return. The data is pushed to your OTLP collector. An admin therefore configures an OTLP endpoint and content-capture settings, and you operate the collector and storage. Compliance API sessions work the other way: Anthropic hosts them, and you pull them over HTTPS with your existing Compliance Access Key.